Claude Cowork, according to Anthropic's product guide for it, changes who does the gathering of context. Once Claude Cowork is reading a user's folders and is connected to that user's apps, the guide says, the gathering is already done by the time the person sits down. The condition matters: the claim applies after folder access and app connections are in place. The result the guide describes is that work needing the person receives their attention before it has been spent hunting for context.